**Q: I was going to branch on `display_name == "Claude Sonnet 4.x"` in my rate limit code. Any reason not to?**

There are two. First, `display_name` is just Anthropic's current label for a group, meant for display, and it might change. Second, only `model_group` entries have it. What every Rate Limits API entry does have is a `group` object with `type` (one of the `group_type` values) and `id`, an opaque identifier prefixed with `rlg_`. A batch group looks like this, with no label at all:

```json
{ "type": "batch", "id": "rlg_01Wn3pBz6kCg9vHtQ7mLxD5a" }
```

Show `display_name` to people when it's present, and base your logic on `type` and on the group's `id`, which never changes.